**Tool schema in a Claude request**

A tool schema is a description of additional functionality that a developer wants to expose to Claude. It is sent in the same request as the user message, so a request that lets Claude use a tool includes both parts. For instance, a server can send the message "What's the weather in San Francisco?" together with a schema describing a `get_weather` tool.